# Design note: one credential for a nightly job that spans three workspaces

**Context.** Our nightly summarization job calls the Claude API through the SDK. It has to run in three workspaces, and the whole team maintains it. This note records how we configure its Developer API key, the secret that lets the job call Claude.

**Identity.** In the Claude Console, the **Linked account** setting determines who a key acts as. We weighed all three options:

- A developer's own name, marked **(you)**, yields a personal key. We want the job to act as a service account rather than as one teammate, so we rejected this.
- **Not linked** yields a legacy workspace key, which should not be used for new integrations. This job is new, so it is ruled out.
- A service account yields a service account key. We chose this. Only organization admins can pick a service account, so an admin has to create the key.

**Reach.** The **Scope** setting names the workspace in which the key works. Because the job needs several workspaces, we choose **Organization**. That choice puts a requirement on the code: every Claude API request must name its workspace in the `anthropic-workspace-id` header.

**Storage.** The Console displays the complete key a single time. The admin copies it at that moment into our secrets manager. Should it be lost, the remedy is to create a new key.

**Delivery to the job.** The job's environment receives the key as `ANTHROPIC_API_KEY`. The SDK reads that variable automatically, and so does the CLI, so the job needs no code of its own to load the key.